A retired teacher has agreed to seek a grant for a community garden, and he has never written an application. He is unsure where to begin and what to type to get useful help from an AI.

Community Funding NZ, the New Zealand grant funder plugin from All Too Human, includes three built-in prompts, meaning ready-made instructions that guide the common jobs. The first finds funders for a project. The second prepares an application by working through the funder's own questions. The third drafts the application in the funder's language.

The teacher can use the first prompt for the garden project, the second once he has chosen a funder, and the third when he is ready for a draft. The prompts are optional. He can also just ask in plain English and let his AI call whichever of the plugin's tools it needs.